When someone returns Claude to the old look on a computer, their iPhone, iPad and other devices follow, because Claude stores both the chosen layout and the sidebar setup with the account. Getting the new look (beta, on Free, Pro, Max and Ultra plans) again requires a step in every browser where the switch back was made. The option to choose in the account menu is "Try the new look."